A backend developer at a media agency is writing the failure handling for a tool that clears add-on install rules. Her handler looks only at the HTTP status, so every 403 is logged with the same vague message and she can't tell one cause from another.

The Remove Plugin Installation Setting endpoint of the Claude Plugins API (`DELETE /v1/organizations/plugins/{plugin_id}/installation_settings/{target}`), available to Claude Enterprise organizations only, has a named error code: `sandbox_egress_restricted`, returned with HTTP status 403. The code is the value of `error.details.error_code` in the response body, so her handler has to parse the body and read that field to recognize it.

The endpoint can also return the general HTTP errors that any method can return. Her handler should check `error.details.error_code` for `sandbox_egress_restricted` and keep a general branch for other failures.